Claude Platform on AWS and Bedrock each have their own add-on in the Anthropic Java SDK, and picking the right one starts with knowing which of the two the application targets. Bedrock is matched by `anthropic-java-bedrock`. A team on Claude Platform on AWS keeps its base `anthropic-java` dependency, for example at version 3.24.0, and places a second dependency beside it at that identical version. The second dependency is `anthropic-java-aws`.